**Q: What's the tradeoff of telling Opus 5.6 to keep its research narrow? Safe to use on every agent?**

Not on every agent. Anthropic tested this text for the start of a Claude Opus 5.6 system prompt:

```text
Keep each tool output small. Use narrow search terms and print only the few lines or the one section you need. Widen only if the first look misses. The reader sees only your final answer, not your research, so anything you found and left out is lost to them.
```

It reduced needless research and cut cost by 10–33 percent on document and research tasks. It also slightly lowered scores on web research and workflow evaluations, so measure quality on your own tasks. The text isn't recommended for coding.